**Worktree cleanup in Claude Code 2.1.143**

Worktree cleanup in Claude Code lost its `rm -rf` fallback in version 2.1.143 (May 15, 2026). Previously, a failure of `git worktree remove` led the cleanup to fall back to `rm -rf`. Dropping that step prevented the loss of gitignored files and files still in progress.